# Questions and Answers on Managed Agents Vault Credentials

These answers concern credentials in the beta Claude API for vaults.

**Do archiving and deleting a credential use the same call?**
No. Archiving has its own endpoint, separate from the one that deletes: `POST /v1/vaults/{vault_id}/credentials/{credential_id}/archive`.

**How many forms can a credential's networking parameters take?**
Two. A `BetaManagedAgentsCredentialNetworkingParams` value is either a `BetaManagedAgentsLimitedCredentialNetworkingParams` or a `BetaManagedAgentsUnrestrictedCredentialNetworkingParams`.

**Can a validation probe, the check run on a credential, end in something other than valid or invalid?**
Yes. The overall verdict, typed as `BetaManagedAgentsCredentialValidationStatus`, can be `"unknown"` as well as `"valid"` or `"invalid"`.

**Is that verdict the same as the refresh status?**
They are different values with different options. The verdict covers the whole probe. The `status` field of `BetaManagedAgentsRefreshObject` covers only a refresh-token exchange attempted during validation, and it is `"succeeded"`, `"failed"`, `"connect_error"` or `"no_refresh_token"`.

**When does the refresh object include an HTTP response?**
Only when its `status` is `failed`. In that case the nullable `http_response` field holds the HTTP error response captured from the token endpoint. A `"connect_error"` status does not populate it.

**What separates `BetaManagedAgentsMCPProbe` from `BetaManagedAgentsRefreshHTTPResponse`?**
The first describes the step of an MCP validation probe that failed. The second is an HTTP response captured while a credential validation probe ran, and it is the type of the refresh object's `http_response` field.